**I'm about to read my first Default Attack Surface Reduction report from the Claude Security plugin. I assume the gates listed in it have already been tested?**

They haven't. This stage of the plugin's attack-surface-analysis skill builds and runs nothing of the target, so the report it asks for lists every gate (a patch that puts default-reachable but unused code out of an attacker's reach) as unverified. The report also contains the pin from the starting instructions, which every reachability claim is relative to, the stage's scope, measurements in numbers, and the confirmed candidates with their axis movement, such as pre-authentication to post-authentication or 0-click to 1-click. Items that are unproven, unresolved or refuted are listed separately.